**The graphing skill: what it is and how it divides the work**

The graphing skill belongs to the claude-tag-data-viz plugin in Anthropic's GitHub repository anthropics/claude-tag-plugins. It turns tabular data into polished charts: timeseries, bar, line, area, pie, scatter, or anything else the data calls for. Output comes as PNG, SVG, or self-contained interactive HTML. The skill is intended for requests to chart, graph, plot, or visualize data where the user wants something better than raw matplotlib defaults.

The skill is built on a small Python kit named chartkit, and it splits responsibility between the kit and Claude. Claude writes the plotting code. The kit handles the elements that should stay consistent from one chart to the next, namely typography, color derivation from the background, the title and caption frame, and offline HTML packaging. Every decision about the chart itself is left to Claude's judgement applied to the data at hand.

Four steps organize the work. Claude first looks at the data and decides what chart it deserves. It then infers colors from context. Third, it writes a short script in its scratchpad that imports chartkit, builds the figure with plain matplotlib (or with a Recharts component when the output is interactive), calls chartkit's `finish` function to apply the title frame, and saves. The last step is to render the chart and look at the result.

The kit also carries three small data helpers: `zero_fill_days(pairs)`, `rolling_mean(values, w)` and `log_floor(values)`. They are not part of every script. The skill tells Claude to use them only when they fit.